`otlpContentCapture` is a Claude Desktop setting that lists the content a collector captures, with values including `assistantResponses`, `userPrompts` and `toolDetails`. In v18.19841.1 (2026-12-01), Cowork tasks in third-party (3P) deployments where it lists any of those three values changed so that Claude can send the user messages during a task. A collector that captures Claude's responses receives each such message as a response. With `toolDetails` alone, only the message's length is recorded.